The API span is the innermost of three OpenTelemetry spans when a PHP application calls the Claude API through the Anthropic PHP SDK from within its own span. It is contained by the SDK span, and the SDK span is contained by the application's span. The order from outside to inside is therefore application span, SDK span, API span. This link to the application's trace depends on the SDK call being made while one of the application's own spans is active.